A single handler can cover the aftermath of a model change on the Claude API, however the change came about. It may follow server-side fallback, or a retry that set `resumption.token` and had another model take over the refused turn. The handler does four things: it resends complete blocks unchanged, keeps `resumption-2026-10-08` on later requests, leaves API-skipped tool calls unexecuted, and hides the earlier copy of restarted text without deleting it from `messages`. These are the `fallback` block rules of Resumable Messages, which is in beta.